**The structure of AI Fluency for Scientists**

Claude Academy's beta course AI Fluency for Scientists arranges its 40 lessons, roughly 3 hours of material with no completion badge, into six sections. In order, they are:

1. "Lay the groundwork"
2. "Give AI the context and goals it needs"
3. "Build good habits for working with AI"
4. "Learn to work agentically"
5. "Find the edge of Claude's evolving capabilities"
6. "Set benchmarks for the progress that matters to you"

Two of these start from a limit that a scientist is likely to meet in practice.

"Learn to work agentically" begins with a property of chat: the person directs every step, so the AI saves time only while that person is present. Working agentically here means handing over a whole workflow and knowing whether the result can be trusted. A learner who finishes it has a tested skill that does part of the work the way the learner would, and an agent that reports on the field every week.

"Set benchmarks for the progress that matters to you" begins with a limit of public evaluation. New models come out often, and their public scores say little about one scientist's own work. A benchmark, in this course, is a repeatable way to measure whether AI is getting better at the tasks that the scientist cares about. The learner also decides in advance what to do when it does get better. With a personal benchmark in hand, a scientist can tell in minutes whether a newly released model is better at their work.